Consider a business that buys your Claude-based product, uses it internally, and also serves Claude to its own customers. Only the internal part of that usage can get zero data retention (ZDR). The business must qualify too. On the models that your terms cover, you offer ZDR to eligible business customers and to no one else, and the existence of user profiles isn't enough to qualify. Some of your customers won't be eligible. Together these limits make up the eligibility rule for end-customer ZDR.